**One login method, no more, for HashiCorp Vault**

Connecting self-hosted Claude Managed Agents to HashiCorp Vault involves three decisions: which Vault to reach, which name prefix holds the server's vault credential secrets, and how the server logs in. Three login methods exist, `approle`, `kubernetes` and `token_file`, and exactly one must be set. The choices are recorded in the settings file under `secret_store`, with `type: hashicorp_vault`. Here the login method is `token_file`:

```yaml
secret_store:
  type: hashicorp_vault
  address: https://vault.internal:8200
  prefix: cma-server/prod/
  token_file: /run/vault/token
```